**Renaming a folder that a cloud session uses**

On a Mac, giving a folder a new name or location doesn't have to mean reconnecting it to the Cowork cloud session that uses it. Claude Desktop asks whether to keep the folder connected. That question is a macOS prompt in Cowork, which first appeared in v6.6395.0, released on 2026-11-17.